**How to check what is mounted in a Managed Agents session**

The beta Create Session call in the Claude API (`POST /v1/sessions`) accepts resources to mount into the session's container, and the session object that it returns lists them in `resources`. These steps confirm that the mounts match your intent.

1. **Sort the entries by `type`.** Three values are possible. A `github_repository` entry gives the `url`, the `mount_path` and, optionally, a `checkout` of a branch or a commit. A `file` entry gives a `file_id` and a `mount_path`. The third type is `memory_store`, a memory store attached to the session.

2. **Confirm which store is attached.** Its `memory_store_id` begins with `memstore_`. The store has to belong to both your organization and your workspace.

3. **Verify the access mode.** The default for `access` is `read_write`. If the agent should only read the store, look for `read_only`, which mounts it as a read-only filesystem.

4. **Review the text that the agent will see.** The `instructions` field holds guidance for this particular attachment on how to use the store. It is limited to 4096 characters and is rendered into the memory section of the system prompt. The store's `description` also appears in the system prompt, and a store that has no description shows an empty string.

A memory store entry in the response can look like this, with a placeholder ID:

```json
{
  "type": "memory_store",
  "memory_store_id": "memstore_abc123",
  "access": "read_only",
  "description": "",
  "instructions": "Check this store for formatting preferences before writing a report."
}
```